**Pending `ToolUseBlock`: two rules for the next request**

A pending `ToolUseBlock` is how programmatic tool calling (a custom tool with `AllowedCallers`, declared beside `CodeExecutionTool20260120Param`) returns an unfinished call in the Anthropic Go SDK. The request that follows has two requirements. It must pass the container id, and the Claude API rejects it when the id is missing. Its user message must consist of `tool_result` blocks only, with no other block type mixed in.

```go
Container: anthropic.MessageCreateParamsContainerUnion{OfString: anthropic.String(id)},
```